**How do you split up a job that's way bigger than one context window on Claude Managed Agents?**

Anthropic's internal defect-search benchmark tested two approaches. Its corpus held about 22 million tokens from 14 public Python package sources, cut into 201 parts, with 130 planted defects.

In the first approach, a single model ran one session for each part, and every session received the findings collected so far. In the second, an orchestrator (a lead agent that hands out work) called a subagent once per part.

Both approaches finished the same way: one more session, with no subagents, assembled the findings. If you copy either pattern, plan for that final assembly session as its own step, separate from the sessions that read the parts.